A data handling status holds for particular endpoints, so a developer who lets Claude persist files between sessions should know which requests it covers. For the tool that reads and writes under `/memories`, the list has one item: the Messages API path `/v1/messages`, called with the `memory` tool. The memory tool's HIPAA eligibility and its zero data retention eligibility, which is restricted for Covered Models, both refer to that endpoint, and no other is named as applicable.